**Why an allowed `rm` command still asks for approval**

An allow rule can match an `rm` or `rmdir` command in Claude Code and the approval request can appear anyway. This happens in the `default` permission mode when the command is recognized as deleting the working directory or some other critical path, because allow rules don't bypass approval for those deletions. Claude Code calls these critical-path removals. Some of them, when they sit in inline scripts and the sandbox's auto-allow mode is in effect, go through with no approval.